**Will `sessions.create` spin up the agent and environment for me when I run an outcome in Claude Managed Agents?**

It won't. The call references an agent and an environment that must already exist, and both are created separately. In the Python SDK, where `client` is an `Anthropic()` instance and `agent` and `environment` are the objects that you created earlier, the session is made like this:

```python
session = client.beta.sessions.create(
    agent=agent.id,
    environment_id=environment.id,
    title="Financial analysis on Costco",
)
```

Note the parameter names: `agent` takes the agent's ID, and `environment_id` takes the environment's ID. Once the session exists, send it a `user.define_outcome` event, which states the target result and the rubric for grading it. Outcomes are in beta.